A genealogy-research tool has a new two-model design that beats last year's setup on cost. Its author calls that proof. The reviewer asks what happens if one Claude model is simply run at a different effort setting.

The reviewer has the right baseline. In an eval-driven cost-reduction search, Step 2 walks combinations of model and effort, and the results form the model×effort frontier: the best cost-versus-score points that single models reach on the app's eval. Any multi-model topology, a team arrangement considered at Step 6, must clear that frontier. The test question is "does this beat what the effort dial gives for free?" Outdoing an old configuration does not answer it. In every comparison measured on representative benchmark evals, one strong model at the right effort won, so the author should plot the team's cost and score against his own frontier.